"Just give me something I can run that prints their bucket IDs," says the on-call lead at a pest control dispatch assistant. One franchise customer says it has registered storage, and the lead wants to see it listed.

On Claude Platform, customer-held buckets for Enterprise Frontier Safeguards (EFS) appear in the Admin API as External Storage, and the Python SDK lists them with `client.beta.organization.external_storage.list`. Passing the customer's user profile ID limits the result to that franchise:

```python
client = anthropic.Anthropic()

storages = client.beta.organization.external_storage.list(
    user_profile_ids=["uprof_011CZkZCu8hGbp5mYRQgUmz9"],
)

for storage in storages:
    print(storage.id)
```

The loop prints one ID per registered bucket. The call corresponds to `GET /v1/organizations/external_storage` and needs an Admin API credential. To check several franchises at once, the `user_profile_ids` list can hold up to 10 IDs.